**Giving two fallback models two different speeds**

Say the first backup model for a refused Claude API request should be fast only and the second should always be standard. Server-side fallback can do this once both models are listed by name: each entry then holds its own `speed` (`"fast"` for one, `"standard"` for the other), and that value takes priority over whatever the request set. A request that relies on the default setting has no such option, because under `fallbacks: "default"` an entry can't be given a `speed`.